**I'm new to managing Claude Desktop. What order should I follow to make SSH remote sessions use the OpenSSH client from Git for Windows?**

On single-user devices with Claude Desktop 3.6556.1 or later:

1. Install the client.
2. In your application control policy, allow the client, the `ssh-keygen.exe` beside it, and Claude Desktop's sign-in helpers.
3. In machine policy (`HKLM\SOFTWARE\Policies\Claude`), set `sshClientPath` to the client's absolute path, such as `C:\Program Files\Git\usr\bin\ssh.exe`, and set `sshTransport` to `system-openssh`.

The installation must come before the settings. If a device receives the settings but lacks the file, every SSH connection on it fails, and Claude Desktop's built-in SSH client doesn't take over. If you use a bootstrap server, it must also return both settings to Windows devices.